**Q: Scripted runs with lots of subagents in Claude Code: allowed under a BAA?**

Yes. The feature is called dynamic workflows, which run many subagents from a script. In a Claude Enterprise organization with the HIPAA configuration applied, dynamic workflows are covered under the Business Associate Agreement (BAA), so members can use them to process protected health information.

They are off by default, and an Owner has to turn them on in **Organization settings > Claude Code**. The HIPAA configuration is the organization setting that brings Claude Code (local mode) and Cowork (local mode) under the BAA. For Claude Code, local mode means a session on the member's own computer, in the terminal or in the Code tab of Claude Desktop.